Adding a custom toolbar button is something the Zoom Meeting SDK supports, but stripping out every built-in control (Participants, Audio, Video and Share among them) is not always possible through supported means. Falling back on CSS hacks gives a brittle result that an SDK update can break. This gap between what forum users expect and what the SDK offers is noted in "Web Component View: UI Customization and Limitations", a reference within the partner-built Zoom plugin for Claude.